Mei's Python function already has a sensible fallback: `get_current_datetime(date_format="%Y-%m-%d %H:%M:%S")` works fine when called with nothing. While describing it for the Claude API in her meeting-notes app, she is tempted to list the format as mandatory simply because it is the only argument.

In a Claude API tool schema, an argument with a default value can be given a `"default"` key in its property and left out of the `required` list. The `input_schema`, the JSON schema describing the function's arguments, then mirrors the Python signature. Because `date_format` is the only argument and has a default, the list is empty:

```python
"input_schema": {
    "type": "object",
    "properties": {
        "date_format": {
            "type": "string",
            "description": "A string specifying the format of the returned datetime. Uses Python's strftime format codes.",
            "default": "%Y-%m-%d %H:%M:%S"
        }
    },
    "required": []
}
```